A sentence with a file path in it is how an Agent Skill tells Claude that more material exists. In a PDF Skill it might read:

```markdown
If you need to fill out a PDF form, read ./forms.md and follow its instructions.
```

A similar pointer sends Claude to `./reference.md` for advanced features. These targets are bundled files, additional content that Claude loads only when needed and that is added as the Skill grows. The pointers are written in `SKILL.md`, the file of YAML frontmatter (`name`, `description`) and Markdown instructions that makes up a basic Skill on its own.